**A new hire's invite to our Claude Team plan ran out before she clicked it. How do I send it again?**

You can resend it from the member list. Email invitations to a Claude Team or Enterprise organization expire after 21 days, and an expired one can be sent again in a few clicks:

1. Open Organization settings > Members.
2. Click the "Pending" tab.
3. Find the person in the list.
4. Select the option to resend the invite.

Member management in Organization settings > Members is open to organization Admins and above, so an Admin, Owner, or Primary Owner can do this. The steps are identical on Team and Enterprise plans.